Marta maintains a Model Context Protocol (MCP) server for a translation agency. One of its prompts asks for a target language, and her colleagues keep mistyping it or opening a separate spreadsheet to check which values exist. She wants the server to propose valid options while people type.

MCP has a standard feature for this, called completion. It lets a server offer autocompletion suggestions for the arguments of prompts and of resource templates. A prompt is identified by its name, and a resource template is identified by its URI. While a user fills in an argument value for either one, the server can supply contextual suggestions for that argument. Marta can therefore implement completion for her prompt's language argument, which spares her colleagues the spreadsheet and uses a mechanism the protocol already defines.